**What `error_code` leaves out in project tags errors**

The `error_code` in a Claude Admin API project tags error (beta) names the kind of problem, such as `invalid_tag_value`, but not the tag that caused it. To find that tag, send the tags one at a time. Each request that the API accepts takes effect, so the project can end up with only some of the tags.